Phone numbers reach a Zoom Room in Zoom Phone through a POST request that identifies the room in its path. Removing a number uses DELETE, and that path identifies both the room and the number.

```
POST   https://api.zoom.us/v2/phone/rooms/{roomId}/phone_numbers
DELETE https://api.zoom.us/v2/phone/rooms/{roomId}/phone_numbers/{phoneNumberId}
```

In the Zoom Phone API inventory bundled with the Zoom plugin for Claude (GitHub repository anthropics/knowledge-work-plugins), the first request is named `assignPhoneNumberToZoomRoom` and the second `UnassignPhoneNumberFromZoomRoom`.